The validation dossier of the binder-gauntlet skill (anthropics/life-sciences repository) is a markdown report on designed protein binders, and it has nine topics. Topic 1 is binding evidence beyond the objective, with controls and the consensus call. Topic 2 is function/blocker, topic 3 is specificity and species cross-reactivity, topic 4 is robustness and topic 5 is native context. Topic 6 gives developability per design, and topic 7 gives interface metrics, which are uncalibrated. The last two record what was left out: topic 8 is candidates set aside and why, and topic 9 is what was not checked and why.